**We just set up the "Anthropic managed" option in Google Cloud. Our backend is Go and Ruby. Which SDK clients do we reach for?**

In the Anthropic SDK for Go, use `googlecloud.NewClient()`, and in Ruby use `Anthropic::GoogleCloudClient`. Claude Models on Google Cloud (Anthropic managed) is called through the client `AnthropicGoogleCloud`, which several languages name differently:

| Language | Client |
| --- | --- |
| C# | `AnthropicGoogleCloudClient` |
| Go | `googlecloud.NewClient()` |
| Java | `GoogleCloudBackend` |
| PHP | `Anthropic\GoogleCloud\Client` |
| Ruby | `Anthropic::GoogleCloudClient` |

In every SDK the name contains `GoogleCloud`, written in all lowercase in Go. A client with `Vertex` in its name is for Claude Models on Google Cloud (Google managed).